**Catching an append-only proxy rule for Claude for Government**

An appliance that only appends its tenant allowlist still passes ordinary traffic, so the mistake is easy to miss. Expose it by letting a test client supply your real tenant ID itself while the proxy is configured with an ID you do not own. A 200 shows that the client's value got through to Claude for Government, and a 400 shows that two headers arrived. Only a 403 confirms that the proxy is overwriting the `Anthropic-Allowed-Tenant-Ids` header with its own value.